# Code review: cost per call in a Claude model comparison (Python)

The pull request adds the third step of Claude Academy's five-step method for picking a model. The steps are to decide the accuracy required, score each model on the same cases, work out what one call costs, compare cost per completed task, and pick the model that has the needed accuracy at the lowest cost.

**Submitted code**

```python
input_tokens = len(prompt_text.split())
output_tokens = len(answer_text.split())
```

**Reviewer comment.** These lines guess token counts from the text. Calls to the Claude Messages API are billed by the token, a piece of the text that models process, and there is no need to guess: every response carries a `usage` block with the exact counts being billed. An illustrative Claude Sonnet 5 call returns this:

```json
"usage": {
  "input_tokens": 780,
  "output_tokens": 41
}
```

A text-based estimate also assigns one input count to all the models being compared. The tokenizer, the part of a model that splits text into tokens, is not the same in every Claude model, so a given prompt can come to a different number of tokens depending on which model reads it.

**Requested change.** With `response` holding the response JSON parsed into a Python dictionary, read the counts separately for each model's calls:

```python
usage = response["usage"]
input_tokens = usage["input_tokens"]
output_tokens = usage["output_tokens"]
cost = (input_tokens * input_rate + output_tokens * output_rate) / 1_000_000
```

Here `input_rate` and `output_rate` are that model's prices per million tokens, which are separate for input and output. The per-call figures feed step four, the comparison by cost per completed task.